**My MCP host is written in Go, and I don't want to lock the model into one scripting language. Can a single sandbox run whatever it writes?**

Look at Wasmtime. In MCP programmatic tool calling, where model-generated code calls MCP tools from inside a sandbox, Wasmtime is the example runtime for sandboxing any language. The code is compiled to Wasm and then run with capability-based security. Its host languages are Rust, C and Go, so a Go host is covered.

Wasmtime is offered as an example, not an endorsement. Weigh it against the isolation you need, and evaluate its maturity for your use case before committing.